An engineer on a freight-quoting platform has to prove to Anthropic's authorization server that requests come from her back end. From an earlier project she copies a helper that generates a key pair inside the app and signs a JWT with it.

That helper has the wrong party signing. In Claude Platform OAuth, a beta service, `auth.claude.com` authenticates an app with a variation of the `private_key_jwt` method from RFC 7523. The proof is a JWT called a client assertion, and the variation is that the developer's identity provider issues and signs it; the app does not. The assertion's `iss` is the identity provider's issuer. On receipt, `auth.claude.com` verifies the JWT against the keys registered for that issuer and against the app's settings. Her back end should obtain the JWT from the identity provider and send that along.